Every month, an administrator at a film post-production company copies names and project titles out of claude.ai by hand, pasting them into a spreadsheet for the internal audit group. A developer offers to automate the chore and asks which records can be pulled programmatically.

For a Claude Enterprise organization, the Compliance API is the feature built for this. It retrieves six kinds of records for audit and export: activity, chats, files, projects, session transcripts, and users. The developer's program calls Anthropic's API and writes the results wherever the audit group wants them, so the user list and the project list come from one integration, with chats and files available when a reviewer asks for more.

The Compliance API acts after the fact and does not block anything. Allowing or denying a request before inference runs is the job of Inference hooks.